**Q: Am I right that in the Claude for Manufacturing plugin the Plant context block is the real config, and the HTML page is only a view of it?**

Yes. The `## Plant context` memory block, written by the plugin's `onboarding` skill, is the authoritative configuration. Every skill reads it via heading match, which means it is found by its heading:

```
## Plant context
```

Its schema is defined in `reference/config-profile.md`, the same file that holds site inheritance and the degradation map. The config profile page that onboarding also renders is a readable record generated from the block. The skill tells Claude to show the full draft first and to write the block only in a later turn, after an explicit yes.